`configs/` and `credentials/` under the Anthropic configuration directory (`<config_dir>`) each hold one file of a profile, the named configuration read by the Claude SDK and the `ant` CLI:

```text
<config_dir>/configs/<profile>.json
<config_dir>/credentials/<profile>.json
```

The first file is non-secret, so it is safe to commit or to build into an image. The second file is secret, and the SDK writes it with mode `0600`.